**Our Claude router fetches new tickets on a timer. Does the interval really matter, or can I just pick any number?**

The interval is the main pitfall of this design, which is called pull-based integration: your code pulls the latest tickets on a schedule and routes them at pull time. Set the pull frequency too high, and you might make unnecessary calls to the support ticket system. Set it too low, and routing might be overly slow, since tickets are only routed when a pull happens. Choose a frequency with both risks in view. The other option for a Claude ticket router is push-based integration, where the ticketing system triggers your service with a webhook event, which requires a public endpoint.